Marta runs a small online shop for handmade ceramics. Every time she sends a monthly update, announces a new glaze line or confirms an order, she rebuilds the email layout by hand, and the results never quite match. She wants designs she can use again and again, across all of those messages.

Email Template Design – Automations.app is a plugin listed in the Claude marketplace that addresses this kind of work. According to its listing, it builds reusable, responsive HTML email templates for newsletters, launches, ecommerce and transactional messages. Those four uses line up with Marta's monthly updates, product announcements, shop emails and order confirmations. To start, she opens the plugin's page on claude.com and selects "Add to Claude".